A film-festival scheduling agent has finished ranking submissions and now needs a new system prompt and a screening-room booking tool. Its history on the Claude API already starts with a server-written summary, followed by several recent turns that contain Claude's reasoning.

That summary is an on-demand `compaction` block (beta `compact-2026-09-04`). The thinking in turns kept after the block verifies only while `system` and `tools` match what the compaction request had. Changing either one can invalidate that thinking, and has no other effect. The one exception is a `defer_loading: true` tool that nothing has referenced.

To lose no thinking, the agent works in two steps. First it sends a compaction request covering the whole conversation, under the old `system` and `tools`, so that no turns are kept. The next request starts with the new block and carries the new prompt and the booking tool.